Sometimes Claude's thinking fills all of `max_tokens` in a Claude API request and the answer never gets started. Raising the limit or lowering effort addresses this, and there is also a way for Claude to pick up that same line of reasoning in a later request. The feature that allows it is Resumable Messages, which is in beta.